**The reg-gap-analysis skill: an overview**

Anthropic's GitHub repository anthropics/claude-for-legal contains a plugin called ai-governance-legal, which supports in-house AI governance counsel. One of its skills, reg-gap-analysis, is a set of written instructions for Claude that compares, or "diffs", a new AI regulation or piece of guidance against an organization's current AI governance posture. The comparison surfaces gaps, ranks them by priority, and yields a remediation plan with owners and deadlines.

The organization's posture is recorded in a practice profile, a file kept at this path:

```
~/.claude/plugins/config/claude-for-legal/ai-governance-legal/CLAUDE.md
```

Reading that file is the first instruction, and Claude is told to confirm that the regulatory footprint and the use case registry have been filled in. Five headings in the profile supply the current state. `Regulatory footprint` records what already applies to the organization. `Use case registry` lists the AI that is actually running and the conditions attached to it. `AI policy commitments` holds what has been promised publicly or by contract. `Vendor AI governance` covers the vendor positions in place, and `Impact assessment house style` shows which assessment practices exist.

With the profile loaded, the skill moves through four stages: scope the regulation, extract its requirements, diff those requirements against the profile, and prioritize the gaps. The resulting remediation plan has four groups, which are must-do, should-do, already compliant, and accepted gaps. It is saved as a dated markdown document for the file. Like every output of the plugin, the plan is a draft for attorney review and not a legal conclusion.